On Monday morning, with barely any usage behind him, a backend developer points Claude Code at a very large repository and gets this:

```text
API Error: Usage credits required for 1M context · run /usage-credits to turn them on (they take effect after you restart Claude Code), or /model to switch to standard context
```

He is confused, because his allowance is nearly untouched. The error has nothing to do with how much he has used. His request needs the 1M-token extended context window, and his plan includes that window only through usage credits, which means metered billing.

This is an entitlement check and not quota exhaustion, so it fires even when the session and weekly allowances have capacity remaining. His choices are the two in the message: turn on usage credits, or switch to standard context.